A clinical pharmacist reviewing an oncology protocol needs model wording for how long volunteers who could conceive a child should use contraception, for women and for men.

The example inclusion criteria in Section 5.1 of the NIH/FDA protocol template, part of the clinical-trial-protocol skill in Anthropic's anthropics/healthcare repository, include both. For females of reproductive potential, the example asks for highly effective contraception for at least 1 month prior to screening, and agreement to use such a method during participation and "for an additional <specify duration> weeks after the end of <study intervention> administration." The angle brackets mark details the author supplies, so the number of weeks is left open. For males of reproductive potential, it asks for condoms or other methods to ensure effective contraception with a partner. This is example text, to be customized as needed for the trial.